**Q: A report built from Claude batch results is due at 9 a.m. When is it safe to submit?**

No submission time is fully safe, because the Message Batches API doesn't promise completion. Processing might take up to 24 hours, and while many batches are done well before that, a batch can also expire without finishing in that window.

Three things determine the actual duration: how large the batch is, how much demand there is at the time, and your own request volume. For a fixed deadline, submit early enough that a 24-hour run still leaves room, poll the batch's status, and decide what the report does with requests whose result comes back `expired`.